**Removing an allow or block entry from a Claude Tag Bundle**

When a Claude Tag Bundle should stop allowing or blocking certain requests, its entry for them can be deleted. Those requests do not get a fixed outcome afterwards: whatever else covers them determines whether they are allowed or blocked. The entry is called a Bundle Domain, and the beta Claude Tag API removes it through Delete Bundle Domain, a `DELETE` request that names both the Bundle and the entry.

```http
DELETE /v1/organizations/claude_tag/bundles/{bundle_id}/domains/{domain_id}
```